A developer maintains a help-desk plugin that sends plain HTTP requests with no SDK. The company has moved its Claude billing to Google Cloud Marketplace, and the plugin still attaches an API key header and a workspace header.

Both headers have to go. On Claude Models on Google Cloud (Anthropic managed), the Anthropic-operated Claude API reached through a Google Cloud project, a raw request authenticates with a Google access token:

```text
Authorization: Bearer <Google access token>
```

The request sends neither `x-api-key` nor `anthropic-workspace-id`. This platform has no API keys, and the workspace ID is already part of the URL. The URL differs from the Claude API's, so the developer takes it from Anthropic's documentation page for this platform. Request bodies, streaming, responses and the `anthropic-version` and `anthropic-beta` headers stay the same as on the Claude API.